Copying a test configuration between two services at an architecture firm produced two different rejections. The code-lookup agent runs Claude Fable 5.2 with thinking type `enabled`, and the drafting agent runs Claude Sonnet 5.5 with `"between_tools"`.

Both tests use `block_binding`, the beta object (header `thinking-binding-controls-2026-08-01`) that controls preserved thinking, the check that a replayed `thinking` block matches the earlier conversation. On a model that runs this check, the object goes with thinking type `adaptive`. Type `enabled` is a 400 on Claude Fable 5.2. Claude Sonnet 5.5's `"between_tools"` type rejects `block_binding`.

One configuration serves both models:

```json
"thinking": {"type": "adaptive", "block_binding": {"prefix_mismatch_behavior": "drop_block"}}
```

When captured requests are replayed for measurement, rewriting the type to `adaptive` does not change the check's verdict.